**Session denies and persistent exclusions in Anthropic Sandbox Runtime on Windows: a comparison**

Anthropic Sandbox Runtime (srt) restricts the filesystem and network access of processes at the OS level. Its Windows support is in alpha and can record a read grant on the user profile, which lets sandboxed commands read listed directories there. Two mechanisms narrow that grant, and they differ in how long they last.

| | Session deny | Persistent exclusion |
| --- | --- | --- |
| Applies to | One session | Every session |
| Set with | `filesystem.denyRead` and `credentials.files` entries | `profileExclude` at install, `exclude` to `grantWindowsProfileRead()`, or the repeatable `srt-win profile grant --exclude <path>` |
| Recorded with the grant | No | Yes |
| Ends | When the session ends | Stays through later runs that do not name it |

Session denies sit on top of the grant. Entries with `mode: "mask"` count among them, because a masked file is unreadable on Windows. The `srt-win` binary writes each deny on every granted path it covers, and a read-denied file may lie inside an `allowWrite` root.

Persistent exclusions take paths inside the profile, either absolute or relative to it. Passing `replaceExclusions: true` (`--replace-excludes`) turns the given list into the whole added list, but built-in exclusions can never be removed.

The two are not interchangeable. A recorded exclusion is protected in all sessions, and no session can then use a directory above it as a write root, so exclusions are meant for stores such as an embedding program's own configuration directory. A session's own `denyRead` or `credentials.files` paths should not be recorded this way. Where an earlier setup recorded one, a project's `.env` for instance, and a session is now refused its project directory, the remedy is to run the grant again with the wanted list and `replaceExclusions: true`.